**From a laptop prototype to your AWS account**

Priya is building a report-formatting agent with Claude Managed Agents on Amazon Bedrock, which is in beta. She wants to try it on her laptop first and move it into the company's AWS account afterward. The sandbox, meaning the place where the agent's built-in tools run, is picked when each session is created, so she can do both by changing one session field.

**Stage one: her machine.** She sets `environment_id` to the self-hosted environment ARN (Amazon Resource Name) of her Amazon Bedrock project. Her formatting skill is a folder in that sandbox, since Amazon Bedrock has no Skills API and no prebuilt skills. Her sample spreadsheets are in the sandbox too, and the new session names them there, because there is no Files API to upload them to.

**Stage two: AWS.** For production sessions she passes the ARN of the team's AgentCore Runtime. The ARN of one of the runtime's endpoints would also be accepted. She makes no call to an environments API, as none exists on this platform.

The move opens a storage option that the laptop stage lacked:

| Content | Own machine | AgentCore Runtime |
| --- | --- | --- |
| Skill folders | Sandbox | Sandbox or Amazon S3 |
| Input files and folders | Sandbox | Sandbox or Amazon S3 buckets |

**One plan she drops.** Priya had hoped to attach the repository that holds her templates as a GitHub repository resource. That feature is not available on Amazon Bedrock, so she places the templates in an S3 bucket and names the folder when she starts each AgentCore Runtime session.